**Which key do I need to change a plugin marketplace's default?**

*I'm new to the admin side of the Claude API. What kind of credential lets me update a plugin marketplace for our organization?*

You need an Admin API key that carries the `write:plugins` scope. That is the credential accepted by `POST /v1/organizations/plugin_marketplaces/{marketplace_id}`, the Update Plugin Marketplace endpoint, which sets the default installation setting of one of your organization's own marketplaces. In curl, the key goes in a bearer header:

```bash
-H "Authorization: Bearer $ANTHROPIC_API_KEY"
```

Here `$ANTHROPIC_API_KEY` holds the Admin API key. Your organization also has to be a Claude Enterprise organization without HIPAA readiness enabled, since the Plugins API isn't offered to Claude Platform (Claude Console) organizations or to ones with HIPAA readiness enabled.